**How the client finds a project ID on Anthropic-managed Google Cloud**

An SDK client can end up with a Google Cloud project even when no project variable is set: it takes the one reported by Google's Application Default Credentials, provided that type of credential carries a project. This is the last step of the lookup on Claude Models on Google Cloud (Anthropic managed), whose clients are in beta. Ahead of it sits the general `GOOGLE_CLOUD_PROJECT` variable, and ahead of that the platform's own `ANTHROPIC_GOOGLE_CLOUD_PROJECT`.

```bash
export GOOGLE_CLOUD_PROJECT="project-a"
export ANTHROPIC_GOOGLE_CLOUD_PROJECT="project-b"  # the client uses project-b
```